**Our company has a parent organization with several linked ones. Can one key read the Plugin installation settings of a child organization?**

It can, if the key has the `read:org_audit` or `read:compliance_org_data` scope and was created for all of the parent organization's linked organizations. On List Plugin Installation Settings (`GET /v1/organizations/plugins/{plugin_id}/installation_settings`, in the Claude Enterprise Plugins API), set the `organization_id` query parameter to the child's UUID or its `org_`-prefixed ID. The endpoint then reads that child instead of the organization the key was created in. A value in neither format returns 400. An organization that is not a child of the key's parent returns 404, as does one where the Plugins API is not available. The `read:compliance_org_data` scope is accepted only while the Compliance API is enabled.